**I've got a connector's ID already. I assume I can fetch just that one without pulling the whole list?**

Yes, that's right. The beta Organization API on the Claude Platform has a Get Connector endpoint for exactly this case. You put the ID in the path:

```
GET /v1/organizations/connectors/{connector_id}
```

The call retrieves one of your organization's Connectors, the one whose ID you substitute for `{connector_id}`. The List Connectors endpoint, `GET /v1/organizations/connectors`, is the one to use when you want the organization's Connectors as a list instead of a single record.